A Tier 1 SDK for the Model Context Protocol (MCP) has release and publication duties alongside its test targets. It needs a stable release with clear versioning, which means idiomatic versioning patterns plus a documented breaking-change policy. Its documentation must be comprehensive and include examples for all features. It must also publish a dependency update policy and a roadmap, defined as concrete steps and work items that track implementation of the required specification components.